Android App Bundle (AAB) is the format that the Zoom plugin's SDK Size Optimization guide recommends for distributing a Zoom SDK app on the Play Store. From a bundle, Google Play automatically generates device-specific APKs, so each user downloads only the CPU architecture that matches their device, which reduces download size. The guide shows this Gradle configuration:

```gradle
android {
    bundle {
        abi {
            enableSplit = true
        }
    }
}
```